Removing old tool uses or thinking from a long Claude API conversation looks like it should cut the bill, since fewer tokens remain. The catch is prompt caching: each removal pass changes the conversation that was cached, so it has to be written to the cache again. In one run measured by Anthropic, the added cost exceeded the savings. The feature that performs these clears is context editing, and it is best understood as a context-window tool for freeing space.